**Keeping an ongoing outage from sinking to the bottom**

In a downtime log sorted by minutes, a machine that is still down would rank last if its duration were recorded as zero. The claude-for-manufacturing plugin prevents this by leaving the duration empty until the stoppage has an end time: as long as `ended_at` is null, the duration is null too, and zero is never calculated in its place. Its downtime record contract presents this as the `absent-is-not-zero.md` rule narrowed to a single field, `duration_minutes`.